**Q: We just enabled Claude's Code Review on our repos. What does it look for out of the box, and how do I point it at the things my team cares about?**

By default, Code Review focuses on correctness, meaning bugs that would break production. That is the starting scope for this feature, which reviews GitHub pull requests for Claude organizations on Team and Enterprise plans.

To change what gets flagged, add guidance files to the repository. Code Review can be tuned with two of them: `REVIEW.md` and `CLAUDE.md`. One detail matters when you edit `REVIEW.md`: a review follows the version from the base or default branch, never the version in the pull request's own changes.